**Q: My Claude Code workflow's `pipeline()` results contain `null`. I expected failed agents to be left out of the array. Is this a bug?**

It is expected behavior. In a dynamic workflow script, an `agent()` call (which spawns one subagent) resolves to `null` when you stop it mid-run or when it hits an unrecoverable API error. `pipeline()`, which runs one subagent per list item, does not remove those values. Each `null` stays in the results array, and so does the slot of an agent that stalled on every attempt. Drop them yourself before using the results:

```javascript
const audits = await pipeline(found.files, file =>
  agent(`Audit ${file} for missing authentication checks.`, { label: file }),
)

return audits.filter(Boolean)
```

Here `found.files` is a list of paths, and `.filter(Boolean)` keeps only the entries that hold a result.